Among the uses of the Admin API on Claude Platform is setup work for customer-managed encryption keys (CMEK). CMEK is the feature in which Anthropic encrypts certain data at rest with a key that the customer created in AWS KMS, Google Cloud KMS, or Azure Key Vault. The Admin API is one way to add such an encryption key and attach it. Once attached, the key can't be removed or replaced.